A shopper's allergies, a company's brand constraints, and safety and legal rules are examples of critical instructions that are never left to a skill in a commerce agent. They always go in the system prompt. Product search joins them there for a different reason, which is that almost every session uses it, and the long tail of features is handled by skills. This division comes from Anthropic's September 2, 2026 guide to commerce agents.